**Q: I'm pretty sure lowering `effort` would save us money on the Claude API, but we have no eval and my lead hasn't signed off on test runs yet. What do I put in the cost report for it?**

Leave it as a proposal. In a Claude API cost-optimization pass, that is the outcome for a lever whose measurement runs weren't approved, and also for a tradeoff lever that still lacks an eval. Lower `effort` is a tradeoff, exchanging cost for intelligence, so both conditions describe your case.

The proposal must state two things: its expected savings and its published quality cost. Write it as its own diff, use the *needs an eval* tag, and list the eval prerequisite and the measurement budget ask in the report's final section.